How much quality a Claude agent can afford to lose points to one of two speed-ups. Anthropic found that saying time matters and displaying elapsed time on each request gave up less score, and saved less time and money, than the alternative, which is setting effort to `low`. Developers who want to see the time-based approach running across several agents can open "Multi-agent teams under latency pressure and budgets", a recipe in the Claude Cookbook.